The host persona in a pub-trivia app still runs on a prompt that its developer wrote several Claude models ago. She has swapped the model name more than once, added a line whenever something misbehaved, and never removed one. Another model change is planned for spring, and she intends to review the prompt then.

She should review it now as well. A prompt audit belongs at two points: today, against the Claude model that is serving players, and again each time the model changes. Every model generation responds to prompts differently, so a long-lived prompt collects text written for models that are no longer in use.

The audit is a free win, a change that cuts spend without lowering quality. In Claude Code it takes one command, which reports what in the project's prompts and request code was written for a different model:

```text
/claude-api prompt-audit
```